**Letting several teams ship Claude Code policy separately**

When more than one team in an organization contributes policy for Claude Code, each team can deploy its own fragment independently of the others. Version 2.1.83, released March 25, 2026, made this possible, and it combined the fragments by merging them in alphabetical order. The place for those fragments was a drop-in directory named `managed-settings.d/`, added alongside `managed-settings.json`.